After a week of testing a recipe site's tagging agent, a developer notices that the conversations from Monday's trials still exist. He had assumed they would vanish once the agent finished its work.

This is expected in Claude Managed Agents, which is in beta under the header `managed-agents-2026-04-01`. A session, the resource that runs an agent, is stateful, and its transcript persists until you delete it. Finishing the task doesn't remove the transcript.

The same holds when the session uses dynamic workflows, the feature that lets an agent write a program to run many agents in session threads. To get rid of old test transcripts, the developer has to delete them, so deletion belongs in his cleanup routine.

Managed Agents is also not eligible for zero data retention (ZDR), except for self-hosted Managed Agents under Legacy ZDR.